`--wes` is the nf-core/sarek parameter that turns on exome mode for whole-exome sequencing (WES) data. Its default is false, and it requires `--intervals`, which points to a BED file of targeted regions. The sarek 3.7.1 reference in Anthropic's Bio-Research plugin shows the two flags together in a run that uses GATK HaplotypeCaller and `snpeff` annotation:

```bash
nextflow run nf-core/sarek -r 3.7.1 -profile docker \
    --input samplesheet.csv --outdir results --genome GRCh38 \
    --wes --intervals /path/to/targets.bed \
    --tools haplotypecaller,snpeff
```